**Q: We can't reach GitHub or `registry.k8s.io` from our network. Can we still install the Agent Sandbox controller for Claude Managed Agents sandboxes?**

Yes. On a Kubernetes cluster other than GKE, download the manifest elsewhere, copy the image to your registry, and name both copies when you run the install script. `IMAGE` is the image as the script's `--help` prints it, and `COPY` is its name in your registry:

```sh
docker buildx imagetools create --tag COPY IMAGE
sh sandboxes/kubernetes/install-agent-sandbox.sh --context CONTEXT --manifest sandbox-with-extensions.yaml --image COPY
```

Two things can go wrong. A copy with another digest leaves the controller in `ImagePullBackOff`. And you must pass the same `--image` on every later run, or the controller moves back to `registry.k8s.io`.